**Questions and answers about Claude Academy's "Introduction to Evals"**

*Why test at all when model comparisons are already published?*
No published model comparison has seen your prompt. The Claude Academy course "Introduction to Evals" answers that gap with an eval, which it defines as a test on your own cases that hands you a number to base a decision on.

*What does a lesson look like?*
There are four main lessons, and each opens with a short video. The lesson then shows how a company called Meridian built an eval for one prompt and ran it.

*Is Meridian a real customer?*
No. Meridian is a fictional engineering consultancy that serves as the course's example.

*Which programming languages appear?*
Python is the language of the course's code. One GitHub Actions workflow, written in YAML, appears in the "Evals in production" lesson.

*Do I have to be fluent in writing them?*
Being able to read the Python and the YAML workflow is enough.

*Does any lesson expect extra background?*
"Evals in production" does. It assumes that you already know pull requests and CI (continuous integration) checks.

*How do I earn the completion badge?*
The course has a graded quiz, and passing it earns the badge.